Customers of a bicycle shop ask a chat assistant which bottom bracket fits their frame, then stare at an empty window while it checks catalog after catalog. The front end displays `text` blocks and discards the rest.

Claude Sonnet 5.5 is in fact writing notes between tool calls about what it found and what comes next. Only short remarks arrive as `text`. Anything longer than a sentence or two comes back as a progress-update `thinking` block, and at the default `thinking.display` that block's text is empty.

The shop's client should obtain note summaries and render each `thinking` block that has text. With adaptive thinking, set `display` to `"updates"` and send the `thinking-display-updates-2026-08-18` beta in the `anthropic-beta` header. With `between_tools` thinking, the blocks already carry summaries. The change counts most in chat and other products where people follow the work live.